# Code review: unprompted cleanup in a throwaway container

**The change.** In a disposable container running Claude Code v2.1.311 or later, the author wants removals of critical paths, such as the working directory itself, to run unprompted. The pull request adds `CLAUDE_CODE_EVEN_MORE_DANGEROUSLY_SKIP_PERMISSIONS` to a settings file's `env` block, adds a deny rule on Edit so Claude can't use that tool, and has a hook launch a second session:

```bash
CLAUDE_CODE_EVEN_MORE_DANGEROUSLY_SKIP_PERMISSIONS=1 claude --permission-mode plan
```

**Comment 1, the `env` block.** This entry does nothing. Claude Code takes the variable from the environment it is launched in and skips it in settings files.

**Comment 2, the Edit rule.** Any deny or ask rule on Bash, Edit or Read keeps the removal prompt on. It counts at launch or as soon as Claude Code reads it, and it goes on counting after removal until `claude` restarts. Drop the rule and leave Edit out with `--tools`.

**Comment 3, the hook.** A `claude` started from a hook or from another session's Bash tool gets no effect from the variable, even inline as written here. Launch from your own shell. Also, don't treat this nested-session limit as a security boundary.

**Comment 4, the mode.** Plan mode isn't covered. Only `bypassPermissions` itself runs these removals unprompted, and only for what the critical-path check flags in the Bash and Monitor tools, including commands Claude Code can't fully parse.

**Suggested replacement**, typed in the container's shell:

```bash
export CLAUDE_CODE_EVEN_MORE_DANGEROUSLY_SKIP_PERMISSIONS=1
claude --permission-mode bypassPermissions
```

Please confirm the container is isolated and its contents can be lost, because `rm -rf ~` can now run without asking.